Augment Code is a coding platform that uses Claude on Google Cloud's Vertex AI. According to Anthropic's guide "Building effective AI agents," it helps developers navigate complex codebases made up of millions of interdependent lines of code. The guide says the platform lets teams understand sophisticated software systems faster, which in turn lets them write, document and maintain code more efficiently.